Screenwriters upload entire scripts to a continuity-checking service, which calls Claude Opus 5.6 through the Claude API. The prompt template opens with the directions, a few sample findings and the writer's question, and the script is tacked on last because that was the easiest string to append.

This is long context prompting, which covers large documents or data-rich inputs of 20k+ tokens, and the order should be reversed. Long documents and inputs belong near the top of the prompt, above the query, instructions, and examples. That ordering improves performance across all Claude models. The new template reads:

```text
{{FULL_SCRIPT}}

{{INSTRUCTIONS}}

{{EXAMPLES}}

{{WRITER_QUESTION}}
```

The double-brace names are placeholders that the service fills in before sending. None of the content changes; only the script's position moves.